A logistics company runs its route-planning assistant on several clouds, and the developer keeps one configuration value for the model name. That shortcut works for Claude Fable 5.2 on five platforms, but Amazon Bedrock needs a different string.

The model ID, the string that selects a model in a request, is `claude-fable-5-2` on the Claude API, Microsoft Foundry, Claude Platform on AWS, and Claude Models on Google Cloud, in both the Google managed and Anthropic managed forms. On Amazon Bedrock (bedrock-runtime), it is `global.anthropic.claude-fable-5-2`. The two AWS offerings therefore differ from each other, since Claude Platform on AWS uses the short ID.

A small Python lookup replaces the single value:

```python
MODEL_IDS = {
    "claude_api": "claude-fable-5-2",
    "foundry": "claude-fable-5-2",
    "claude_platform_aws": "claude-fable-5-2",
    "google_managed": "claude-fable-5-2",
    "google_anthropic_managed": "claude-fable-5-2",
    "bedrock_runtime": "global.anthropic.claude-fable-5-2",
}
```

The dictionary keys are the team's own labels.